New objects arrive all day in the bucket of a comic-book lettering studio, and its developer wants to trace which identity puts them there and how far that identity reaches. The studio holds its own Amazon S3 bucket for Enterprise Frontier Safeguards (EFS).

Anthropic writes retained data through `anthropic-efs-${RoleDigest}-ingest`. Its only S3 statement is this one:

```yaml
- Sid: WriteSlabAndMedia
  Effect: Allow
  Action: ["s3:PutObject", "s3:AbortMultipartUpload", "s3:ListMultipartUploadParts"]
  Resource:
    - Fn::Sub: "${RetentionBucket.Arn}/slab/*"
    - Fn::Sub: "${RetentionBucket.Arn}/safeguards-data/slab/*"
    - Fn::Sub: "${RetentionBucket.Arn}/media/*"
    - Fn::Sub: "${RetentionBucket.Arn}/safeguards-data/media/*"
```

Four folders are covered, and `slab-manifest/` is not among them, so an object there did not come from this role. The ingest role cannot get objects or list the bucket. Reading retained data goes through a separate role, `anthropic-efs-${RoleDigest}-read`.